An estimator at a manufacturing plant needs to see why a customer request looks worth quoting or not, and needs room to push back on that view. For this reason the final step in bid/no-bid scoring hands over a recommendation and stops short of a decision: either `bid` or `no_bid`, together with readable reasoning that the estimator is free to dispute. This is Step 4, "Recommend, never decide", in the bid/no-bid reference of the `customer-inquiry-intake` skill, which ships in Claude for Manufacturing within anthropics/claude-plugins-official.